An IT administrator at a university lab is laying out a spreadsheet of the roles in the lab's Anthropic organization. Before choosing columns, she needs to know what details Terraform can give her about each role.

She is using the `anthropic_rbac_roles` data source from the Anthropic Terraform provider, which is in public beta. It returns RBAC (role-based access control) Roles in a list named `items`, and each entry has five attributes:

- `id`: the ID of the role, a String.
- `display_name`: the name of the role, a String.
- `source`: nested attributes saying whether the role is built-in or custom.
- `created_at`: when the role was created, a String.
- `updated_at`: when the role was last updated, a String.

All five are read-only, so she can report them but cannot set them through this data source.